In a knitting-pattern generator, a quick model writes the rows and a stronger one checks the shaping plan. The developer's handler looks for a different block name for successes and for failures, and the failure branch never runs.

The feature in use is the Claude API advisor tool (beta `advisor-tool-2026-03-01`), where the request's model consults a stronger advisor model. Its response block has the type `advisor_tool_result` for every advisor model and every outcome, so the block type only locates the block. The type of the block's `content` tells the three cases apart: plaintext advice, encrypted advice and a failed consultation.

```python
for block in response.content:
    if block.type == "advisor_tool_result":
        payload = block.content
        if payload.type == "advisor_result":
            print(payload.text)
        elif payload.type == "advisor_redacted_result":
            pass  # encrypted_content: keep for replay
        elif payload.type == "advisor_tool_result_error":
            print(payload.error_code)
```

In this Python handler, replay means appending the full `response.content` to `messages` on the next turn.